Say you check three Claude models on Amazon Bedrock while preparing an AWS account for zero data retention (ZDR), and two of them allow the retention mode `none` but the third doesn't. The right move is to leave the retention mode unchanged and reach out to your Anthropic account team. Passing on most models isn't enough to switch. The deciding value is `allowed_modes`, returned per model by the "Check a model's effective mode and allowed modes" request on `bedrock-mantle`.